The Claude Team plan for scientists has an inactivity condition. If a group has no activity for 90 days, Anthropic may return it to standard Team pricing so that discounted seats go to active researchers. The change is not made without warning, because Anthropic emails the workspace admin before it happens.